# Code review: Bash sandbox settings for Claude Code on a Mac

A developer on macOS proposed these user settings for Claude Code's Bash sandbox, which limits where Claude's shell commands write and which hosts they reach. The project uses SSH remotes on GitHub and on `ssh.bitbucket.org`, a local app at `myapp.test:3000`, and an AWS profile that uses SSO.

```json
{
  "sandbox": {
    "network": {
      "allowedDomains": ["github.com:443", "bitbucket.org", "myapp.test:3000"],
      "allowLocalBinding": true
    },
    "filesystem": { "allowWrite": ["~/.aws/cli/cache"] }
  }
}
```

**`github.com:443`.** Drop the port. As written, the entry excludes port 22, so Git over SSH fails. If a corporate proxy is in the path, confirm that it permits port 22 as well.

**`bitbucket.org`.** This entry doesn't cover `ssh.bitbucket.org`, which the Bitbucket Cloud remote uses. Add that host.

**`myapp.test:3000`.** The name points to this computer, so the sandbox network proxy refuses it with `resolved to a loopback address` even though it is allowed. Put its IP address and port next to it.

**`allowLocalBinding`.** On macOS, `true` is the fix when a sandboxed command can't reach a localhost server. Be aware that all localhost ports become open to sandboxed commands.

**`allowWrite`.** For profiles that assume a role or use SSO, `~/.aws/cli/cache` has to be created and listed, in addition to the `filesystem.allowRead` entry for the tool's location. SSO also needs `~/.aws/sso/cache`. The cost is that any sandboxed command can swap the cached credentials, or leave a symlink that later makes `aws` write a file outside the sandbox.

The corrected host list:

```json
["github.com", "bitbucket.org", "ssh.bitbucket.org", "myapp.test:3000", "127.0.0.1:3000"]
```